**The `slack` argument is just a pointer, right? Updating it on `anthropic_beta_claude_tag_slack_channel` should be an in-place edit.**

It isn't one. That argument holds Slack's own workspace and channel IDs, and changing it makes Terraform replace the resource, with consequences for two channels.

The channel you're leaving is removed from Claude Tag permanently, along with its sessions and memory.

The channel you're moving to gets first-apply treatment. If it's already set up in Claude Tag, the apply clears whichever of `enabled`, `instructions`, `model`, `environment_id`, and `guest_policy` you leave out of `settings`, and the stored values can't be recovered.

While `deletion_protection` is `true`, the plan for this change fails. All of this concerns the beta Claude Tag API, which only Claude Enterprise organizations can use.